"We use Claude on Google Cloud" was the whole handover note left for the new Java developer of a greenhouse watering advisor. She cannot pick a dependency from that sentence, because two offerings match it and the Anthropic Java SDK treats them separately.

Her first question should be who manages the offering. The answer determines the `Backend`, the platform-specific class passed to the client:

| Offering | Backend class | Artifact | Note |
|---|---|---|---|
| Claude Models on Google Cloud (Google managed) | `VertexBackend` | `com.anthropic:anthropic-java-vertex` | |
| Claude Models on Google Cloud (Anthropic managed) | `GoogleCloudBackend` | `com.anthropic:anthropic-java-google-cloud` | Beta |

The class with "GoogleCloud" in its name serves the Anthropic-managed offering, which is easy to guess backward. Whichever artifact she picks is installed alongside `anthropic-java`, at the same version.